# Briefing: inspecting query cells after scANVI label transfer

**Scope.** This briefing covers the inspection steps in the label transfer reference of the scvi-tools skill, which ships in the bio-research plugin of Anthropic's knowledge-work-plugins repository. It assumes that a reference scANVI model (`scanvi_ref`) and a query model (`scanvi_query`) exist, and that query cells already carry `predicted_cell_type` and `prediction_score` columns.

**Seeing both datasets at once.** Every reference cell is tagged `"reference"` and every query cell `"query"` in `obs["dataset"]`. Each object stores its model's `get_latent_representation()` output under `obsm["X_scANVI"]`, and `sc.concat([adata_ref, adata_query])` merges them into `adata_combined`. The UMAP is built on that latent space:

```python
sc.pp.neighbors(adata_combined, use_rep="X_scANVI")
sc.tl.umap(adata_combined)
sc.pl.umap(
    adata_combined,
    color=["dataset", "cell_type", "predicted_cell_type"],
    ncols=2
)
```

The three colorings show which dataset a cell belongs to, the annotated cell type and the type that scANVI predicted, arranged in two columns.

**Checking the predictions.** Two quality control checks are given. Confidence filtering sorts query cells by their prediction score. Marker validation compares predicted types with genes known to mark them:

| Predicted type | Known markers |
|---|---|
| T cells | CD3D, CD3E |
| B cells | CD19, MS4A1 |
| Monocytes | CD14, LYZ |

The validation loop reports the average expression of each listed gene within the cells assigned to that type. It prints nothing for a type that no cell was predicted as, and it ignores a marker that does not appear in `adata_query.var_names`.